**`continue_unthreaded` on the message thread helper**

`continue_unthreaded` is a creation setting of the SDK helper for message threads, the beta Claude Messages API feature that keeps a conversation on the server briefly. With it, the helper responds to a `thread_unsupported_request` error by sending that turn, and all later turns, without the `thread` field. By default, both `thread_unsupported_request` and `thread_fingerprint_mismatch` (a changed fixed field) reach the calling code. In Python (`anthropic` 2.2.0 or later) the option is `unsupported_request_behavior`:

```python
thread = client.beta.messages.thread(
    model="claude-opus-5-6",
    max_tokens=16000,
    unsupported_request_behavior="continue_unthreaded",
)
```